A research coordinator, Amara, has a developer on loan for a month. She wants her lab's Zoom chat to have an assistant that answers free-form questions in conversation, and the developer asks which example to study first.

For that goal, the Team Chat sample selection guide in the Zoom plugin for Claude recommends Zoom's zoom-chatbot-claude-sample. The guide suggests it for developers who want to integrate an LLM (a large language model), who need conversational AI, or who want to see LLM integration patterns. The plugin's overview of official samples lists it as a Node.js project of Intermediate complexity, best for the "LLM integration pattern". Amara's developer can begin with the repository at https://github.com/zoom/zoom-chatbot-claude-sample, which matches her need for conversational answers from a language model.